A Zero Data Retention arrangement, abbreviated ZDR, rules out enabling HIPAA readiness in the Claude Console for the Claude Platform on AWS organization that has it, because one requirement is an organization without ZDR. The way forward is a separate organization set up in another AWS account. An active private offer for Claude Platform on AWS is needed for that separate organization too, so this requirement has to be met there before HIPAA readiness can be turned on in the Console.